**I've been cleaning up our Claude Tag settings and figured I'd just put every Slack channel on Inherit so I don't have to touch them again. Will that get them all off the old version?**

Only if the level above them is already on the new version. **Inherit**, an option of the **Claude Tag version** setting, works only when the channel's workspace, or the **Slack** page that sits above the workspace, is set to **New**. **New** means Claude Tag, while **Legacy (disabled)** is the retired earlier Claude in Slack.

Before relying on **Inherit**, open the workspace under **Claude's access > Channels** and set **Claude Tag version** to **New** on its **Advanced** tab. Look at the **Advanced** tab of **Claude's access > Channels > Slack** as well, and set it to **New** if it shows **Legacy (disabled)**.